**We've had a first-party Claude API organization for ages. Which setting flips it over to Claude Platform on AWS?**

No such setting exists. An existing organization can't be converted in place, so your first-party Claude API organization will never become a Claude Platform on AWS organization.

Every sign-up through the AWS Console provisions a fresh Anthropic organization that is tied to your AWS account. It stands apart from any other organization your company has with Anthropic. That holds even for a Claude Enterprise organization procured through AWS Marketplace, which is a claude.ai chat plan and not an API platform. Plan the move as a cutover to a new organization, and create that organization first.